`requiredMinimumVersion` sets a version floor in Claude Code managed settings. On any version below it, Claude Code refuses to start.

```json
"requiredMinimumVersion": "2.1.309"
```

The floor excludes older builds, some of which lack certain managed settings or enforce them less completely. There is a limit to its reach: the key arrived in a build from early June 2026, and it has effect only on that build and those released after it.